**Worked example: clearing several old chats in the Claude app**

Priya has finished planning a trip and has four conversations in the Claude app about flights, hotels, packing and restaurants. She wants all four gone and would prefer not to open each one in turn. Bulk deletion, the app's way of deleting multiple conversations at once, fits her need.

She begins by finding Recents, the list of conversations where bulk deletion takes place. To reach it, she hovers her pointer over the left side of the window and selects "View all".

In Recents she moves the pointer over the conversation about flights. A selection box appears for that conversation when she hovers over it, and she checks the box. Checking the box marks the conversation as one of those to be deleted. She then hovers over the hotels, packing and restaurants conversations and checks the box that shows up for each.

With all four conversations selected, Priya clicks the "Delete Selected" button, which deletes the conversations she checked.

Her route through the app was therefore: hover on the left side of the window, choose "View all", hover over each unwanted conversation and check its box, and finish with "Delete Selected".